A nonconformance row without a due date cannot be called late or punctual, so Claude for Manufacturing gives it a label of its own, "no due date", and counts it as neither. Lateness is reserved for rows that remain unclosed while carrying a due date earlier than today. Only those rows are classed as "overdue" on the plugin's Quality Register dashboard.